In a sports-analytics product, a helper agent finishes pulling match statistics, reads them, and goes quiet. The developer is about to write a timer that nags the helper to report to the lead agent.

Claude Managed Agents already has a reminder for this case. With async tools (beta, header `managed-agents-2026-04-01`), a subagent can read a script's output and then wait without replying to the primary thread. The server can remind it to reply, once, and that reminder adds a model request.

Some silence is also expected by design. A subagent's final reply to the primary thread is held until the subagent's turn ends. If the lead agent needs early figures, the subagent can send a message sooner, before the final reply, so interim statistics don't have to wait for the turn to end.